`sts:GetWebIdentityToken` is required for calling Claude Platform on AWS, and a custom IAM policy can grant it conditionally. The statement below allows it only when the platform's gateway makes the call and names one of Anthropic's two audiences. The `AnthropicFullAccess`, `AnthropicLimitedAccess`, and `AnthropicReadOnlyAccess` managed policies apply the same restriction.

```json
{
  "Effect": "Allow",
  "Action": "sts:GetWebIdentityToken",
  "Resource": "*",
  "Condition": {
    "ForAnyValue:StringEquals": {
      "sts:IdentityTokenAudience": [
        "https://api.anthropic.com",
        "https://platform.claude.com"
      ]
    },
    "StringEquals": {
      "aws:CalledViaLast": "aws-external-anthropic.amazonaws.com"
    }
  }
}
```